**Webhooks, WebSockets and RTMS compared in the Zoom plugin's routing**

Three skills in the Zoom plugin, a partner-built Claude plugin in Anthropic's knowledge-work-plugins repository, deal with events and media. The plugin's Query Routing Playbook, a reference file of the `zoom-general` routing skill, groups `zoom-webhooks`, `zoom-websockets` and `zoom-rtms` as event/media skills and gives each a different trigger.

`zoom-webhooks` is the route when a developer wants to receive event callbacks via HTTP. Its purpose is event lifecycle notifications.

`zoom-websockets` applies when the developer needs a lower-latency event stream. The playbook describes it as persistent real-time event transport.

`zoom-rtms` concerns media and transcripts. A query about ingesting a live audio, video or transcript stream goes to this skill, which is the real-time media and transcript pipeline.

The first two both deliver events, and latency is the signal that separates them. When a query leaves Claude with low confidence about the route, the playbook has it ask one focused question before final routing, and one of its sample questions addresses this choice: "Is webhook latency acceptable, or do you require persistent low-latency events?"

All three skills enter the sequence at the same late point. Claude begins with `zoom-general` for triage and architecture, includes `zoom-oauth` if any protected resource access is required, and picks one primary runtime/API skill from `zoom-meeting-sdk`, `zoom-video-sdk` and `zoom-rest-api`. The event/media skills are added after that, based on requirements.